**Design note: an internal inventory of Claude API service accounts**

*Goal.* Our provisioning tool calls Create Service Account (`POST /v1/organizations/service_accounts`) and stores what comes back, so that engineers can look up each workload identity we created.

*What we are recording.* A service account is a named non-human identity inside our organization, targeted by workload identity federation rules. It amounts to a name plus an organization, and authorization sits on the federation rules that reference it. The inventory therefore describes identities, and it should not be presented as a full picture of access.

*Columns.* We keep one column for each field of the returned `ServiceAccount` object: `type` (the value `"service_account"`), `id`, `name`, `description`, `organization_role`, `created_at`, `updated_at`, `archived_at`, `created_by_actor_id`, `updated_by_actor_id` and `archived_by_actor_id`.

*Nullability.* `description`, `archived_at` and the three `*_by_actor_id` columns must allow null, because the API types each of them as a string or null.

*Status.* None of the fields is a boolean archived flag. We derive the status from `archived_at`, a date-time string: a row with a value there is shown as archived.

*Attribution.* The actor fields report who created the account, who last updated it and who archived it. Their values are tagged IDs with a `user_` or `svac_` prefix, which means the actor may be another service account rather than a user. The interface should read the prefix before labeling the actor, and it should display a blank when the field is null. Since `updated_by_actor_id` covers only the most recent update, it cannot serve as a history of editors.